**Q: We're pointing Claude Code at Claude Platform on AWS. How do I tell it which workspace to use, and where does the key from the AWS Console go?**

Two environment variables cover this. `ANTHROPIC_AWS_WORKSPACE_ID` identifies the workspace. It is required for Claude Platform on AWS, and Claude Code attaches it to every request as the `anthropic-workspace-id` header.

The workspace API key that you generated in the AWS Console goes in `ANTHROPIC_AWS_API_KEY`. Claude Code sends it as `x-api-key`. That key takes precedence over AWS SigV4, so when the variable is set, the key is what authenticates your requests.

```bash
export ANTHROPIC_AWS_WORKSPACE_ID="your-workspace-id"
export ANTHROPIC_AWS_API_KEY="your-workspace-api-key"
```